`configure-codacy` is a skill in the Codacy plugin for Claude Code that tailors Codacy configuration to a project. It discovers the project's stack, enables the right tools and patterns, runs analysis, and reduces noise. One way it cuts noise is by disabling patterns that are irrelevant to the project or noisy.